**Sensitive information requiring review and Additional topics**

**Sensitive information requiring review** is a part of the **Personal connectors** admin tab for Claude Tag at `claude.ai/admin-settings/claude-tag`. It shows examples of what the sensitive-content check looks for when Claude is about to post results from members' own claude.ai connectors to a Slack channel. Under **Additional topics**, an Owner can add topics of their own, for example "Board meeting notes are confidential", and Claude holds results that touch them.